**Pinning Opus with `ANTHROPIC_DEFAULT_OPUS_MODEL`**

`ANTHROPIC_DEFAULT_OPUS_MODEL` pins Claude Code's `opus` alias when you give it a version-specific model ID for your provider. These examples pin Opus 4.8:

```bash
# Amazon Bedrock
export ANTHROPIC_DEFAULT_OPUS_MODEL='us.anthropic.claude-opus-4-8'

# Google Cloud's Agent Platform or Microsoft Foundry
export ANTHROPIC_DEFAULT_OPUS_MODEL='claude-opus-4-8'
```

The other families follow the same pattern through `ANTHROPIC_DEFAULT_FABLE_MODEL`, `ANTHROPIC_DEFAULT_SONNET_MODEL` and `ANTHROPIC_DEFAULT_HAIKU_MODEL`, each set to a version-specific ID in the form that your provider uses.